**Do powered-off installs count when I check which CAs a Claude Enterprise MCP tunnel depends on? We also have two installs sitting in the same Kubernetes cluster.**

They count, and so do both installs in the shared cluster. Before an Owner revokes a certificate authority (CA), print the CA fingerprint of every install of the tunnel, including stopped ones and any that share a cluster or host.

On Helm, print each fingerprint with that install's own name and its own cluster context. On Docker Compose, print it from that install's own deployment directory. An added Docker Compose host uses the CA of its first host. A CA that you miss could be revoked, and requests on any install using it would fail immediately. Research preview tunnels need release 3.0.0 or later for this procedure.